**Walkthrough of a small script that acts on a grader's verdict (Python SDK)**

This function belongs to a tool that runs outcomes in Claude Managed Agents (beta). An outcome is a task that a grader scores against a rubric. The function receives the `result` of a `span.outcome_evaluation_end` event and decides whether to fetch the deliverable.

```python
from anthropic import Anthropic

client = Anthropic()

def on_verdict(session, result):
    if result == "needs_revision":
        return "still iterating"
    if result == "failed":
        return "compare description and rubric"
    if result in ("satisfied", "max_iterations_reached"):
        files = client.beta.files.list(scope_id=session.id, betas=["managed-agents-2026-04-01"])
        if files.data:
            content = client.files.download(files.data[0].id)
            content.write_to_file("/tmp/output.txt")
        return result
    return result
```

The first branch does nothing, because `needs_revision` means that the agent is starting another iteration cycle. The second flags `failed` for a person. That result sends the session to `idle` and signals that the rubric does not apply to the deliverables, as when it contradicts the description.

Two results share the download branch. After `satisfied`, the session transitions to `idle`. After `max_iterations_reached`, one final acknowledgment turn comes first and no more evaluation runs, so the function returns the result to let the caller mark the file as not having passed.

Retrieval takes two Files API calls. Files that the agent wrote to `/mnt/session/outputs/` in the sandbox are listed by passing the session ID as `scope_id`, a filter that needs the `managed-agents-2026-04-01` beta header on the list request. The download then uses a file ID. The `if files.data:` check covers an empty list. Files can be listed a few seconds after the session goes idle, so the caller should retry after a short delay when nothing was saved.